A game studio's bug-triage agent is told to save its findings at `/mnt/memory/findings.md`, and the write fails every time. The developer considers building a custom save tool.

No custom tool is needed. In Claude Managed Agents, the agent reads and writes a memory store (beta; text documents that persist across sessions) with the standard agent toolset, which must be enabled at agent creation. The problem is the location. The sandbox mounts the parent directory `/mnt/memory/` read-only, so writes to any path there outside a store's own mount fail.

The file belongs under the store's mount path, given in `mount_path` on the session's memory-store resource. For a `read_write` store named "Demo Memory", `/mnt/memory/demo-memory/findings.md` works. Writes under that path persist to the store and stay in sync across sessions sharing it; self-hosted sandboxes propagate them only at a sync.